During rehearsals, a stage manager asks a lighting cue planner to rework the second act. The tool streams from the Claude API with Claude Opus 5.6 and `display: "summarized"`, and a tester notes three phases: silence, a summary of the reasoning, and then a smoothly typed answer. The developer suspects buffering in the web server.

The pattern comes from the model. On Claude Opus 5.6 and Claude Sonnet 5.6, a thinking block's summary isn't sent until that block's reasoning ends. A streaming client therefore gets a stretch with no text, followed by the summary in `thinking_delta` events, the stream events that carry a thinking block's text. Everything else in the response, progress updates included, streams as usual.

The interface should expect that pause and show a waiting state, while the code goes on reading `thinking_delta` events to collect the summary once it arrives.